Every member has to be seen for an organization-wide cap check to mean anything, and a member on an unread page is never flagged. In Claude Enterprise, this applies to cost rows from the Usage and Cost Analytics API as much as to effective limits and increase requests from the Spend Limits API. Both APIs split their results into pages linked by an opaque cursor. Give each list request an explicit `limit`, such as `limit=1000` on a cost query, and go through all of the pages.